**Q: After a Managed Agents run, I'd love to know whether the outcome was judged as met. Does the session say that anywhere?**

It does, in the `outcome_evaluations` array of the session that the Claude API's beta Get Session endpoint (`GET /v1/sessions/{session_id}`) returns. The example response holds this entry:

```json
{
  "completed_at": "2026-03-15T10:02:31Z",
  "description": "Produce a 2-page summary as summary.md",
  "explanation": "All five sections present with inline citations.",
  "iteration": 0,
  "outcome_id": "outc_011CZkZRSw2kEfs6ncTVmjxP",
  "result": "satisfied",
  "type": "outcome_evaluation"
}
```

The verdict is in `result`, here `"satisfied"`, with an `explanation` string beside it. The `description` states the outcome, `outcome_id` identifies it with an `outc_` prefix, and the entry also gives `iteration` and `completed_at`.